**Value formats to expect when parsing an updated Workspace**

Code that reads the reply to a Workspace update in the Claude API meets dates as strings, not numbers, in Anthropic's sample response. The value `"2024-10-30T23:58:27.427722Z"` belongs to `created_at`, and `"2024-11-01T23:59:27.427722Z"` belongs to `archived_at`. A third string, `"f8a7b6c5-4d3e-4f1a-8b9c-0d1e2f3a4b5c"`, looks like a UUID and has no prefix of the kind that the Workspace's `wrkspc_` ID has; it is the `compartment_id`. These values are part of the Workspace object returned with HTTP 200 by Update Workspace.